`ToolSearchToolBm25_20251119Param` declares the BM25 variant of tool search in the Anthropic Go SDK. Its `Type` field is a string enum that the developer must set, and the value it takes is `anthropic.ToolSearchToolBm25_20251119TypeToolSearchToolBm25_20251119`. Note the underscore between `Bm25` and the version `20251119`, which appears in the struct name and twice in the enum value; the regex variant's names have no such underscore.

```go
bm25 := anthropic.ToolSearchToolBm25_20251119Param{
    Type: anthropic.ToolSearchToolBm25_20251119TypeToolSearchToolBm25_20251119,
}
```